`next_page` and `page` work as a pair on Claude Tag API lists (beta, Claude Enterprise organizations only). The response's `next_page` holds a cursor, and the following request sends it back unchanged as `page` (`Page` in C# and Go). The other query parameters stay the same, and the loop ends at `"next_page": null`. Don't parse, modify, or construct a cursor. Changing `include_inherited`, the parameter that selects stored or inherited values, between pages returns `400`.